Developers who already pay 1.1x for US-only inference on the Messages API will meet the same data residency multiplier in agent sessions. Tokens that would cost $0.50 USD at standard rates cost $0.55 USD under it. In Claude Managed Agents, the multiplier covers the tokens of every session that runs an agent whose `model.inference_geo` is pinned to `"us"`. Anthropic's Managed Agents rates, this one included, don't apply on Amazon Bedrock, where billing is handled by AWS.